The `"hooks"` key in `settings.json` is where Claude Code reads hook definitions for project and user configuration. No standalone hooks file exists at either of those levels, so hooks placed in a file of their own never fire and don't show up when you run `/hooks`. Plugins are the one exception: a plugin loads a separate `hooks/hooks.json`.